The Meta Ads by OG plugin in the Claude marketplace offers reporting and checks for Facebook Ads and Instagram ads, as its listing describes them. It provides live performance reports broken down by age, country and placement. It also lets users see where ads cost more or were rejected, and it checks the user's Meta Pixel. These functions apply to the Meta ad account that the user has connected.